**I printed CA fingerprints on all our Claude Enterprise MCP tunnel installs for a leak check. Isn't that output the complete list of expected certificates?**

Not always. The tunnel's proxy can use an old certificate authority (CA) that the fingerprint command doesn't print. With the Owner's help, add the old fingerprint from your records in either case:

* A CA replacement failed or is unfinished, or a CA was lost, and a proxy might still serve the old server certificate. Proxies on added hosts count.
* An install that has ever connected to this tunnel prints nothing, or prints a fingerprint that an Owner can't find under **Certificates** on the tunnel's page.

The Owner compares this list with the tunnel's certificates, and requests fail immediately on any install whose CA gets revoked while still in use.